A construction estimator keeps everything for a bid in one Google folder: a PDF of the specifications, the client's Word brief, an Excel cost sheet, a subcontractor's OpenDocument spreadsheet, and some site photos. She has been converting each one by hand because she assumes Claude handles only Google's own formats.

With the Google Drive connector turned on in a conversation, Claude can read these types from Drive:

- Google Docs, Google Sheets, and Google Slides
- PDF
- Word, Excel, and PowerPoint files
- OpenDocument text, spreadsheet, and presentation files
- PNG and JPEG images

Her documents and spreadsheets are all on the list, and so are the photos if they are PNG or JPEG. She can ask Claude to find and read them. For a very large file of any type, the content Claude receives can be incomplete, which matters for a long specifications PDF.